# Similar settings, different arrangement: why the bucket defines EFS

Two Claude workspaces can share a reviewer policy and a key policy and still fall under different arrangements.

The first workspace uses the default option, Anthropic managed. It reaches Claude's most capable models, and Anthropic runs automated safety monitoring on it. The cases which that monitoring flags are Safety Cases. On this option, Enterprise Data Controls covers two choices: whether a small, specialized team at Anthropic or the customer's team reviews Safety Cases, and whether the encryption key is Anthropic-managed or the customer's. Suppose this customer picks its own team and its own key.

The second workspace uses Enterprise Frontier Safeguards (EFS), which is in beta. Automated monitoring by Anthropic runs here as well, and people at the customer's organization, not reviewers at Anthropic, examine the Safety Cases. The customer's own key is the recommended choice, though an Anthropic-managed key is allowed.

Storage separates the two. Sealed Safety Data consists of prompts, responses and model reasoning, encrypted in Anthropic's format. In the first workspace it goes to Anthropic-managed storage, so Anthropic holds encrypted copies of prompts and responses, and the workspace is not on EFS. In the second it goes to a bucket in the customer's cloud account, which EFS requires. Anthropic retains no prompts or responses, which makes EFS Zero Data Retention (ZDR).

An eligible organization chooses EFS when it wants models such as Claude Fable 5.2 and needs Sealed Safety Data kept in its own account. Holding the data does not include reading it: the customer's team cannot read Sealed Safety Data, even in its own bucket.